# Worked example: tagging `secrets-vault` 2.1.0 for Claude Code

The Claude Code plugin `deploy-kit` declares a dependency on `secrets-vault` with a version constraint, which is a semantic-version range:

```json
{ "name": "secrets-vault", "version": "~2.1.0" }
```

Claude Code resolves that range against git tags on the repository that hosts `secrets-vault`. The maintainer of `secrets-vault` therefore tags each release so the constraint can resolve.

**The tag name.** Release tags follow the pattern `<plugin-name>--v<version>`, and `<version>` must match the `version` field in `plugin.json` at the tagged commit. With `"version": "2.1.0"` in the manifest, the tag is `secrets-vault--v2.1.0`. Because the plugin's name leads the tag, several plugins in one marketplace repository can each have their own version history.

**The preview.** From the plugin directory, the maintainer views the plan first. This creates nothing:

```bash
claude plugin tag --dry-run
```

**The release.** With an `origin` remote configured to receive the tag, the maintainer runs:

```bash
claude plugin tag --push
```

No tag name is typed, since the command builds it from the manifest. Four checks come before the tag is created. The plugin is validated. If the plugin directory sits inside a marketplace checkout, `plugin.json` and the marketplace entry must agree on the version. The working tree under the plugin directory must be clean. The tag must not exist already, or the command refuses.

**The output.** A successful run prints `Created tag secrets-vault--v2.1.0`, and `--push` adds `Pushed to origin`. Had the maintainer left off `--push`, the command would have printed the `git push` command to run by hand.